**"Promptable" needs both sides open**

"Promptable" describes an offering built on Claude only when two conditions hold together: end customers, meaning your own customers, can give Claude open-ended instructions, and they can get open-ended output back. Meeting one condition doesn't earn the label. If your product reliably limits the instructions, the output, or both, the offering is non-promptable, provided that the product enforces the limit. The distinction matters when you offer end customers Enterprise Frontier Safeguards (EFS) or, on certain models, zero data retention (ZDR).